The multimodel strategies on Claude Platform, advisor first and orchestrator second, add another model to a workload and come late in the order of cost levers to try. Ahead of them are prompt caching, input trimming, tool search, code execution for data files, the Batch API, a prompt audit, a model upgrade, effort changes and output-length settings. Fast mode is the only lever placed after them.